A beekeeping co-op maintains one setup checklist for its hive-inspection agent, which some chapters host on AWS and others on Google Cloud. The developer needs to mark which location details each chapter must fill in on its self-hosted Claude Managed Agents server.

Both clouds use `inference.region` (`CMA_INFERENCE__REGION`), which has no default, but they treat it differently. With the `vertex` provider it is required and names a location in Google Cloud's Agent Platform. With `bedrock` it names the AWS Region and may be omitted, in which case the server uses whichever Region the AWS SDK's default chain finds.

Google Cloud chapters have one more line to consider. `inference.project_id` (`CMA_INFERENCE__PROJECT_ID`), a `vertex`-only setting, is the Google Cloud project in which calls are made. It is required unless the Google credential names a project. The checklist marks the region mandatory for `vertex` and optional for `bedrock`.